**Q: Terraform won't let me destroy my `anthropic_beta_workspace`. What's blocking it?**

The likely cause is `deletion_protection`. In the Anthropic Terraform provider, this boolean argument of `anthropic_beta_workspace` defaults to `true`, so it is on even if your configuration never mentions it. While it is on, Terraform refuses to destroy or replace the workspace, both of which archive it.

Getting past it takes two steps in order. Set the argument to `false` and apply that change first:

```terraform
resource "anthropic_beta_workspace" "example_beta_workspace" {
  name                = "Workspace Name"
  deletion_protection = false
}
```

Once that apply has gone through, you can run the destroy or the replacement.